**Approving a Bash command and moving to auto mode in one step**

While answering a Bash permission prompt in the Claude Code CLI, you can allow the command and hand later reviews to auto mode's classifier model with a single choice. This needs v2.1.247 or newer, a session in `acceptEdits` or Manual mode, and auto mode available. The choice is labeled **Yes, and switch to auto mode**. It's absent when a hook or one of your `ask` rules forced the prompt, because switching wouldn't remove such prompts, and it's absent from PowerShell tool prompts.